**Reply to a Colleague: Your Managed Agents Wrapper Starts One Step Too Late**

Hi Dana,

I read your outline for the internal wrapper around Claude Managed Agents. It opens with a call to `/v1/sessions`, and that call can't come first.

A session refers to an agent by ID, so the agent has to exist already. Every flow begins with `POST /v1/agents`. What you create there is a persisted, versioned object describing the agent's capabilities and persona: its model, system prompt, tools, MCP servers and skills.

Once you have that ID, starting a session combines three things:

1. the ID of the pre-created agent,
2. an environment, which is the template that configures container provisioning,
3. the initial instructions.

You get back a stateful interaction that produces an event stream, so plan for the wrapper to consume events.

Your outline also has a `ContainerClient` class. Please remove it. Agents live at `/v1/agents`, sessions at `/v1/sessions` and environments at `/v1/environments`, and that is the full list for the four core concepts. The container, the isolated compute instance where the agent's tools execute, has no endpoint for such a class to wrap.

You asked where the changelog repository and the style-guide file should go. Both are session resources. A resource can be a file, a repo or a memory store, and resources are attached at startup. Have the wrapper gather them before it starts the session.

Send me the revised outline when it's ready.

Marek